For a household's holding in one named fund, Claude asks CAIS's assistant CAISey for six items, each dated: account, share class, commitment, called to date, unfunded commitment and NAV. Ahead of a meeting, a different question seeks the count of the household's alternative investment positions, their total estimated value with as-of dates, and the amount and due date of any upcoming capital calls. These are the single-position template and the held-away check template of `ask-caisey.md`, a file in Anthropic's Claude for Financial Advisors plugin.